`protected_fields`, `price_bearing_fields` and `listing_update_blocked_fields` are three tuples that control field edits in the merchant agent of anthropics/commerce-agents. Fields in `protected_fields` can never be staged. Fields in `price_bearing_fields` are the ones the price cap reads. Fields in `listing_update_blocked_fields` may not be included in a free-form listing update. When a domain prices under another name, such as a nightly rate, a monthly fee or a tier price, it appends to these tuples and never replaces them.